**Design note: carrying lessons between sessions of a build-triage agent**

*Problem.* A build-triage agent on Claude Managed Agents (beta) starts a new session for every failed build. The team wants what it learns about flaky tests in one session to be available in later ones.

*Choice.* The design uses a memory store, the persistent memory of Managed Agents. Its contents survive across sessions, and it is scoped to the workspace. The store holds memories, which are individual text documents of at most 100KB each. Every memory sits at a `path` and has an ID of the form `mem_...`. Because of the size limit, the team keeps one document per test suite instead of one ever-growing log.

*Setup.* The store is created once with CreateMemoryStore, which takes `name`, `description` and `metadata`:

```http
POST /v1/memory_stores
x-api-key: <key>
anthropic-version: 2026-10-21
anthropic-beta: agent-memory-2026-07-22

{"name": "build-triage", "description": "Notes on flaky tests"}
```

Memory store endpoints have their own beta header. Sending `managed-agents-2026-04-01` together with `agent-memory-2026-07-22` on such a request returns a 400.

*Attachment.* Each triage session receives the store through an entry in its `resources[]` array:

```json
{"type": "memory_store", "memory_store_id": "<store id>"}
```

*Constraint.* That entry is accepted only when the session is created, so a session that is already running can't be given a store afterward. The job that launches triage sessions therefore looks up the store ID first and includes the entry in its `sessions.create` call.